**I want TypeScript types for the hillclimb state v2 objects that my adapter emits. What is the full shape of `SplitScore`?**

It has five fields, and four of them are optional:

```ts
{
  score:  number,
  ci_lo?: number,
  ci_hi?: number,
  n?:     number,
  significant?: boolean,
}
```

`score` is the numeric result. `ci_lo` and `ci_hi` are the lower and upper ends of a confidence interval, and `n` is a number as well. `significant` is a boolean judged against the baseline; when it is false, the hillclimb report greys the score out and badges it "within noise". The renderer shows what is present and hides what is absent, so you can emit only the optional fields that you have values for.